**Q: My impression is that Anthropic sees AI-era cyber defense as a job for more than just companies with security budgets. Is that right?**

Yes. On its cybersecurity solutions page, Anthropic addresses defenders across industries, research, open source and government, and argues that all of them must act. It sets out two goals. The immediate one is to find and fix what is exposed today. The longer-term one is to build a durable advantage that drives vulnerabilities "ever closer to zero in the future." Anthropic ties the urgency to its expectation that AI capabilities for finding and exploiting vulnerabilities will spread across models within months and reach everyone, attackers included.